**Strange one: my Rivet app calls Zoom's APIs without trouble, but none of my events work. Where would you look?**

Look at the webhook endpoint and the webhook token. The fast decision tree in the Rivet SDK preflight runbook, from the partner-built Zoom plugin in Anthropic's `anthropics/knowledge-work-plugins` repository, covers this exact symptom. When the API works but events fail, it points to a wrong endpoint URL, port or path, or to a bad webhook token.

The expected path is `/zoom/events`, which a `@zoom/rivet` app exposes for each active receiver endpoint. Ports are noted per module, so check the port of the module whose events fail. The credential used for webhook verification is `webhooksSecretToken`.